**Worked example: one token for meeting summaries and Zoom Docs**

A developer has installed the Zoom Plugin, the partner-built Claude plugin in `partner-built/zoom-plugin` of Anthropic's knowledge-work-plugins GitHub repository. The plugin exists for planning, building, and debugging Zoom integrations: it helps select a Zoom surface, shape implementations, debug failures, and route to the relevant Zoom references. The developer now wants live workflows for meeting summaries and for creating Zoom Docs.

Two of the plugin's connectors, its bundled Zoom MCP (Model Context Protocol) servers, are involved. Summaries fall under `zoom-mcp`, which handles Zoom-hosted workflows for meetings, recordings, summaries, and meeting assets at `https://mcp-us.zoom.us/mcp/zoom/streamable`. Document creation falls under `zoom-docs-mcp` at `https://mcp.zoom.us/mcp/docs/streamable`, which also covers Zoom Docs retrieval and Markdown-based document workflows.

The developer inspects the scopes, or permissions, on an existing OAuth token and finds that it includes both the main Zoom MCP scopes and the Zoom Docs MCP scopes. That satisfies the plugin's condition for sharing, so both variables receive the same value:

```bash
export ZOOM_MCP_ACCESS_TOKEN="your_zoom_user_oauth_access_token"
export ZOOM_DOCS_MCP_ACCESS_TOKEN="your_zoom_user_oauth_access_token"
```

Had the token carried only one set of scopes, the condition would not have been met.

Exporting the values is not the last step. The MCP servers have to restart with the new environment, so the developer restarts Claude Code; re-enabling the plugin is the alternative. Later the developer rotates the shared token, updates both variables, and restarts Claude Code again, because the restart requirement covers rotation as well as first-time setup.